**Network controls and tenant restrictions for Claude Desktop**

Tenant restrictions let an organization limit the hosts `api.anthropic.com` and `claude.ai` to its own Claude organizations. Claude Desktop needs both hosts, so the network control for them is this limit, and the allowed organizations should include the one that uses the Enterprise Admin Console. Alongside tenant restrictions, the organization's firewall or secure web gateway blocks every inference endpoint other than those of its inference provider. Together these measures limit Claude Desktop to the organization at the network level.